A data scientist maintaining a crop-yield forecasting repository wants a tiny Python script that prints how heavy the project's `CLAUDE.md` instructions file is in Claude's terms. File size in kilobytes has been the stand-in so far, and it is not a token count.

The Anthropic Python SDK offers `client.messages.count_tokens`, which calls the Claude API's `count_tokens` endpoint. Import the client, create it, read the file into a `user` message, and look at the returned object's `input_tokens` attribute:

```python
from anthropic import Anthropic

client = Anthropic()
resp = client.messages.count_tokens(
    model="claude-opus-5-6",
    messages=[{"role": "user", "content": open("CLAUDE.md").read()}],
)
print(resp.input_tokens)
```

The printed number is the token count of `CLAUDE.md` for `claude-opus-5-6`. Because counts vary by model, the `model` value should be whichever ID inference will use. OpenAI's `tiktoken` is no substitute here, as it undercounts Claude tokens.